**I always end my date ranges at 23:59:59. Will I lose the last second of the day in Claude's token usage report?**

On `GET /v1/organizations/analytics/usage`, the Claude API's beta Get Token Usage By Dimension endpoint, you won't. A timestamp that falls in the last second of a minute, such as 23:59:59, counts as the start of the next minute. These two values therefore end the range at the same point:

```
ending_at=2026-03-31T23:59:59Z
ending_at=2026-04-01T00:00:00Z
```

Since `ending_at` is exclusive, both cover March 31 through to its end. The rule applies to `starting_at` too: a start of `2026-03-31T23:59:59Z` is treated as `2026-04-01T00:00:00Z`, so that last second of March 31 isn't part of the range.